**Q: The Claude Code installer threw `schannel: next InitializeSecurityContext failed`. A colleague got something about a "secure channel" in PowerShell. Are these related?**

They are. Each one means the TLS handshake, the step that establishes the encrypted connection, failed. During a Claude Code install the failure can appear as any of these:

* `curl: (35) TLS connect error`
* `schannel: next InitializeSecurityContext failed`
* `Could not create SSL/TLS secure channel` in PowerShell
* `Could not establish trust relationship for the SSL/TLS secure channel` in PowerShell

The fixes to work through are updating your system CA certificates, enabling TLS 1.2 in Windows PowerShell 5.1, and checking for a corporate proxy or firewall that inspects TLS. If you see `CRYPT_E_NO_REVOCATION_CHECK` or `CRYPT_E_REVOCATION_OFFLINE` on Windows, go straight to working around blocked certificate revocation checks.